**If score matters more than spend on a bug-hunting job, how much extra does Claude Fable 5.2 by itself cost, and for how many points?**

Anthropic's internal defect-search benchmark, which involves work larger than one context window, gives two comparisons for Claude Fable 5.2 running alone across effort levels from `low` to `high`:

- Against Claude Opus 5.5 alone at `high`, it scored 1.6 to 5.9 points higher and cost 1.5 to 2.4 times as much.
- It scored 3.2 to 7.5 points higher than with Claude Sonnet 5.5 subagents, and cost 2.2 to 3.4 times as much.

So the higher score came with a higher bill across that whole effort range. The figures reflect list prices when they were measured, so confirm them on your own tasks.